**`user_logged_out` (Compliance API)**

`user_logged_out` is the activity type of the `UserLoggedOut` object returned by the Compliance API endpoint GET `/v1/compliance/activities`. It records that a user signed out, whether from one session or from all sessions. The object has a required `actor` along with optional `type`, `id`, `created_at`, `organization_id` and `organization_uuid` fields, and it defines no further fields of its own.